A security engineer at a hotel group is connecting the company's monitoring platform to Claude, and the platform asks for a credential. The group has several linked Claude Enterprise organizations, and she wants one credential that covers them all.

She needs an access key for the Claude Compliance API, which lets security platforms monitor Claude activity. For Claude Enterprise, keys are created in Organization settings > API by clicking "+Create key" under Keys.

The reach of a key depends on who creates it. The Primary Owner can create a key covering every linked organization, while Owners can create keys limited to their own organization. For group-wide coverage she asks the Primary Owner. An Owner's key would suit a single organization. Admins don't see the page at all, and only the Primary Owner can enable the Compliance API, which comes before creating a key.